**Why an updated computer could lose its SSH sessions in December 2026**

After the Claude Desktop update of 2026-12-15, a computer might fail to start or reach an SSH session when the host was missing two programs. This applied where administrators put the software on SSH hosts on their own or supplied it from a mirror. Both pieces had to be in place ahead of the update: the SSH helper whose version starts with 1934eedc486e, and Claude Code 2.1.347. That Claude Code version was also the one bundled with the release, Claude Desktop v19.28495.1.